Before adding a rental-search tool to his setup, Kwame, a hobbyist developer who likes to understand what his software does, asks one thing: does it follow the instructions a website publishes for automated visitors, or does it ignore them?

Those instructions live in a site's robots.txt file, and the Airbnb Search & Listings Desktop Extension for Claude addresses them directly. Its listing in the Claude plugin marketplace states that it "Respects robots.txt by default with option to override for testing purposes." So if Kwame installs it and changes nothing, the extension follows robots.txt while it searches Airbnb. An override does exist, but the listing ties it to testing, which means compliance is the normal setting and the override is the exception.